**Claude Code monorepo configuration: what it controls and what it leaves open**

Monorepo configuration in Claude Code, such as per-directory CLAUDE.md instruction files, `Read` deny rules in `permissions.deny`, and sparse worktrees set through `worktree.sparsePaths`, determines what Claude sees. These settings decide which conventions load, which files Claude is blocked from opening, and which directories a worktree checks out. They are only part of the picture for a change that touches several packages. In that case, the way the developer scopes the task and orders its steps also affects the result.